**One plugin got blocked when I tried to install it in Claude, and another shows a caution banner. We're on Enterprise. What's going on?**

Those results match what skill scanning does. On the Claude Enterprise plan, when your organization has skill scanning turned on, plugins are checked for malicious content both when they're installed and when they're updated. There are two kinds of flag. A plugin with malicious content is blocked, while a plugin that may carry risk shows a caution banner. Because updates are checked too, the scan isn't limited to the first installation. The check depends on both conditions: the Enterprise plan and skill scanning being turned on for the organization.